In a TypeScript service, the reply to a `session.status_run_started` webhook goes out while a detached promise empties the self-hosted Claude Managed Agents queue, because a session run outlives the delivery timeout. That promise needs polling that does not block, ends on an empty queue and leaves stopping to the handler, which is `client.beta.environments.work.poller({environmentId, environmentKey, blockMs: null, reclaimOlderThanMs: 2000, drain: true, autoStop: false})`. For every item claimed, it calls `client.beta.environments.work.worker({workdir}).handleItem({workId, environmentId, sessionId, environmentKey, workSecret: work.secret})`. Omitting `workSecret` makes sessions with memory stores fail at claim time.